**Can I take a Claude safety issue to the Australian regulator, or is Anthropic my only option?**

Anthropic is not your only option. You can refer a matter to the eSafety Commissioner, which is the Australian Government's independent online safety regulator. The Claude Help Center article "Report a Concern: Australian DIS Standard compliance" has a part headed "How to refer a matter to the eSafety Commissioner", and it links to the instructions you should follow. Anthropic's own channels are also available: the "thumbs down" button on Claude's response, additional reporting options, and a complaint link for harmful material or other aspects of the online safety standards.